A solo founder typed `/ux-copy error message` and now wants to write a request that gives Claude more to work with for her subscription app.

The ux-copy skill in Anthropic's Design plugin offers users three tips. The first is to be specific about context: "Error message when payment fails" is better than "error message." The second is to share the brand voice, since a line such as "We're professional but warm" helps the skill match the tone. The third is to consider the user's emotional state, because error messages need empathy while success messages can celebrate.

Her second attempt applies all three:

```
/ux-copy Error message when payment fails. We're professional but warm. The user is frustrated and wants to keep their subscription.
```

It names the exact moment, states the voice and describes how the customer feels.